Nadia, a private tutor, paid for a full year of Claude Pro just a few weeks ago. She now wants a higher plan but fears losing most of what she prepaid.

Moving from an annual Claude Pro plan to a Claude Max plan preserves that value. If the remaining balance on the annual Pro plan is greater than the Max plan price, she receives a credit to her account for the remaining balance. That credit is applied to future subscription costs.

To upgrade, Nadia logs in, selects "Upgrade to Max," chooses the 5x or 20x usage tier and confirms. Upgrades work differently for subscriptions bought through Google Play, where the new plan's full price is charged and unused value turns into extra days.